If a Claude Platform workspace needs a different name or a new color, the Claude Console can change it in three steps. Pick the workspace in the list, then open the three-dot **More actions** menu and select **Edit details**, and finally save after making the update. Renaming isn't possible for the organization's default workspace, which also can't be deleted or archived.